**The verdicts `satisfied`, `failed` and `interrupted`**

`satisfied`, `failed` and `interrupted` are three terminal values of `result` on the `span.outcome_evaluation_end` event in Claude Managed Agents on Amazon Bedrock (beta), so no evaluation cycle follows any of them. `satisfied` means the criteria were met and the session goes idle. `failed` means the grader determined that the rubric does not apply to the deliverables. `interrupted` means the user sent an interrupt while evaluation was in progress.